**Setting length, structure and content for Claude's output**

Suppose a story from Claude must stay short, contain a defining moment and feature more than a lone protagonist. The prompt can state "keep under 1,000 words" to constrain length, "include a clear action that reveals the character's talent" as a structural requirement, and "include at least one supporting character" to specify content. Instructions of this type, which describe attributes of the finished text, are what the Claude with Amazon Bedrock course on Claude Academy calls quality guidelines.